Three sticky notes sit on a sprint board at a solar-panel installer: "follow vendor setup," "get logins," and "read vendor docs." The team wants its Claude API quoting assistant to use a supplier's hosted tools, and nobody has put the notes in sequence.

The supplier runs a remote MCP server, which provides remote access to services and tools through the MCP protocol and is reached with the Anthropic MCP connector API. Connecting follows this order:

1. Review the documentation for the specific server.
2. Ensure the necessary authentication credentials are in hand.
3. Follow the server-specific connection instructions from the company that provides it.

The notes become docs, logins, setup. A fourth note is needed too: review the supplier's security practices and terms before connecting, because developers should connect only to remote MCP servers they trust.